# Migration note: keeping or retiring an in-house summarizer on the Claude API

Many teams that call the Claude API already own a summarizer. It has three parts, all written by the team: the summarization call, the prompt for that call, and the rewrite of the history, which sends the summary back as one of the application's own messages. No beta header or parameter is involved, since everything runs in application code. Such a summarizer can hold recent turns word for word and can run in the background.

**When staying put is reasonable.** The in-house approach fits if it already exists and swaps the entire history for the summary.

**When it falls short.** On models with preserved thinking, thinking blocks in turns that the summarizer keeps fail the prefix check. Recent turns can be retained, but their thinking can't.

**What a move to compaction on demand changes.** This beta feature has Claude write the summary server-side as a replacement for the older turns, which removes the need for the team's summarization code. The team still controls timing and writes a compaction loop:

1. Send a request for the summary at a moment the application picks.
2. Take the compaction block that the API returns.
3. Put that block first in `messages` and remove the messages it summarizes.

**What happens to thinking afterward.** With on-demand compaction on a model with preserved thinking, kept turns retain their thinking, subject to certain conditions. A team needs to study those conditions only if it sends thinking blocks back and also keeps recent turns or compacts in the background. Any other team can skip them.